A wholesale bakery's developer maintains her own agent loop, which handles both a supplier website and a desktop order-entry program. When one action in a turn fails, she answers every later one with a shared message, "skipped". She wants to know whether that is right for the desktop side.

It is not. With the computer toolset, in beta in the Claude Python and TypeScript SDKs, a failed computer call leads the SDK's tool runner (the helper that runs the agentic loop) to answer the later computer calls of the same turn with this text:

```
Not executed: an earlier computer action in this turn failed.
```

A hand-written loop has to return that exact sentence for each skipped computer call. One shared message cannot serve both toolsets, because skipped browser calls get a different text.